If your own plugin in claude.ai or the Claude desktop app shows no **Share** option, or shows one that merely copies a link, check whether the plugin has been cleared by your Team or Enterprise organization. Sharing is unavailable during the check, after the check blocks the plugin, and when the check is unable to complete. The check in question is your organization's security scan, and the plugin has to pass it before you can share.